Priya maintains an agent that triages community bug reports. A helper agent reads the submitted files and reports back to the main agent. Some submissions contain sentences phrased as commands, and she wonders whether anything examines the helper's write-up before the main agent takes it in.

Her helper is a subagent in the Claude Agent SDK, meaning a separate agent instance that the main agent, called the parent, spawns for a subtask. A subagent's intermediate tool calls and results stay in its own conversation, and only its final message returns to the parent. In Claude Code v2.1.210 and later, Claude Code scans that final report for instruction-shaped patterns before the parent reads it. The scan is tied to that version, so Priya should confirm that her application runs on Claude Code v2.1.210 or later before counting on it.